The upfront trust check in `/claude-api hillclimb` is a prerequisite that establishes an eval is trustworthy before the loop of changing and re-scoring a Claude-powered app begins. Its proof covers the start of the run only. A grader problem confined to one feature, such as a subtly wrong rubric or a stale canonical answer, can still come to light rounds later, typically as a feature whose score will not respond to added content.